Daniela runs IT for a logistics firm, and staff have started asking why Claude behaves differently across their apps this week. She suspects someone flipped an organization-wide switch and wants to see when it happened.

The Compliance API activity feed answers this. Calling `GET /v1/compliance/activities` lists compliance activities for her tenant, and two activity types cover the organization's "Let Claude work across apps" setting. `org_work_across_apps_enabled` is recorded when the setting was turned on, and `org_work_across_apps_disabled` when it was turned off. She can request only those two:

```
GET /v1/compliance/activities?activity_types[]=org_work_across_apps_enabled&activity_types[]=org_work_across_apps_disabled
```

Each result has an `actor`, an optional `created_at`, and optional `previous_value` and `current_value` fields, each a boolean or null. Since those two values may be missing or null, her script should rely on `type` to tell the direction of the change.